To let a new conversation resume from files Claude saved earlier, an application points its handler (the code executing Claude's file requests) at the store the earlier conversation used, and includes the identical entry in `tools`, namely `{"type": "memory_20250818", "name": "memory"}`. With both in place, the new conversation works from the existing memory. This is how continuity across conversations is achieved with the memory tool on the Claude API, supported on Claude 4 and later models.